**An answer that was close but failed the Cookbook RAG evaluation**

Listing "type" and "text" as required fields got part of the picture right, because both belonged in the structure. The reference answer, however, called for "index" and "delta" and placed type and text within "delta", so the response received a false verdict. Leaving out a critical item, or swapping in another, was enough to fail despite partial overlap. The grader applying this standard was Claude 3.5 Sonnet, the judge model in the recorded end-to-end evaluation of the Claude Cookbook's RAG (Retrieval Augmented Generation) guide, published July 2, 2024.